The Browser pane in Claude Code Desktop, the Code tab of the Claude desktop app, is where your app opens when you run your dev server in the desktop. It can also open external sites. With the app previewed there, Claude can view it as it runs, test endpoints, inspect logs, and iterate on what it sees. Claude Code Desktop is available with a Pro, Max, Ultra, Team, or Enterprise subscription.